**I'm writing a parser before I've made a live call. What comes back when I retrieve an RBAC group from the Claude API?**

The Get RBAC Group endpoint (`GET /v1/organizations/rbac_groups/{rbac_group_id}`, Claude Enterprise organizations only) returns an `RBACGroup` object. Anthropic's example 200 response has seven fields: `id`, `created_at`, `name`, `role_ids`, `source_type`, `type` and `updated_at`.

```json
{
  "id": "rbac_group_012rppKaSVsmTo6NqRDXQXNF",
  "created_at": "2024-10-30T23:58:27.427722Z",
  "name": "Engineering",
  "role_ids": [
    "rbac_role_016J8xVtKpDq3Wy9ZmN2hR4s"
  ],
  "source_type": "direct",
  "type": "rbac_group",
  "updated_at": "2024-10-30T23:58:27.427722Z"
}
```

In this sample, `role_ids` is an array of strings and each of the other six fields is a plain string. The group is the top-level JSON object of the response.